Before approving a junior colleague's pull request, a tech lead named Adaeze wants a short review checklist. The pull request adds several Python functions that Claude will call from their logistics app, which uses the Claude API, and so far her team has reviewed such code by instinct.

These are tool functions: plain Python functions executed when Claude decides it needs extra information to help a user. Three best practices apply to them. First, use descriptive names, so that the function name and the parameter names clearly indicate their purpose. Second, validate inputs by checking that required parameters aren't empty or invalid, and raise errors when they are. Third, provide meaningful error messages, because Claude can see them and might retry the call with corrected parameters. Adaeze can check each function against those three points.